**`maxTokens` for `$.model.complete`**

`$.model.complete` is a method of the mods API in Claude Code, the set of `$` calls that a mod's hooks can make. Its `maxTokens` value is 1024 by default. A mod can raise it, up to 64,000 or the model's output limit. A mod that expects more than 1024 tokens from a call has to set `maxTokens` itself, since leaving it out keeps the default.